**Which keys does `summary.json` take? Eval variant directory, claude-api skill's report builder.**

Four: `description`, `label`, `target` and `suspicious`. The `target` key takes one of these values:

- `"system_prompt"`
- `"skill"`
- `"tools"`
- `"code"`

A variant where you rewrote the system prompt would use `"system_prompt"`, and one where you edited application code would use `"code"`.

The whole file is optional. When a variant directory has no `summary.json`, the report builder falls back to the first line of `change.md`, the file in which a non-baseline variant explains what changed and why. If you skip `summary.json`, make that line a clear statement of the change.